Business logic, error handling strategies and architectural decisions are the areas where a developer can gain hands-on skill by doing the implementation personally. A plugin for Claude Code is built around that aim, leaving those parts of a task for the user to write. It appears in the claude.com plugin marketplace under the name Learning Output Style.